**Data persistence in the Canopy build plan**

Canopy's build plan, part of Anthropic's archived riv2025-long-horizon-coding-agent-demo repository, stores all of the JIRA-like app's data in Amazon DynamoDB, reached through an AWS Lambda API. On the frontend it uses React Query for caching, optimistic updates and background refetching. Saving is automatic: the plan specifies no save button, because mutations (changes to data) fire API calls themselves.